A nonprofit's treasurer sees spending categories in her email agent's chat and asks whether she could click one to filter, rather than typing a request each time. The volunteer developer has only been producing static text.

A component covers this in the UI State and Components Specification of the email-agent demo (anthropics/claude-agent-sdk-demos). A component is a frontend React component defined as a TypeScript/React file. It declares which UI state (persistent, structured data) it depends on, specifies how to render that state, and can include interactive elements that trigger actions. Below, `stateId` declares the dependency, `FinancialDashboardState` is the state's type, and each button calls `onAction`.

```typescript
export const config: ComponentTemplate = {
  id: "spending_chart",
  name: "Spending Chart",
  description: "Visualizes expenses over time by category",
  stateId: "financial_dashboard"
};

export const Component: React.FC<ComponentProps<FinancialDashboardState>> = ({
  state,
  onAction
}) => (
  <div>
    {Object.keys(state.categories).map((category) => (
      <button
        key={category}
        onClick={() => onAction('filter_by_category', { category })}
      >
        {category}
      </button>
    ))}
  </div>
);
```